Before giving a Workload Identity Federation rule the `org:admin` scope, check the service account that the rule targets: it has to be an `admin`, since the other role, `developer`, doesn't qualify. More generally, the scopes available to a federation rule on Claude Platform depend on one attribute of its target service account, which is `organization_role`.